**Does it matter whether I send my message or start listening first in a Managed Agents session?**

It does: start listening first. Claude Managed Agents calls this stream-first ordering, meaning you open the session's Server-Sent Events (SSE) stream before sending any events. The stream delivers only what occurs after it is opened, with no replay of the current state or of historical events. In this TypeScript sketch, `openStream` and `sendMessage` stand for your own helpers around `GET /v1/sessions/{id}/events/stream` and `POST /v1/sessions/{id}/events`:

```ts
const stream = await openStream(sessionId);  // opens SSE connection
await sendMessage(sessionId, text);
```

Because the first call is awaited, the connection is already open when the agent begins working on your message.